**Timing of a fetch requested together with a shell command**

*I believed Anthropic's hosted tools always finish before the response reaches me. True when my own tool is called too?*

Not in that case. When Claude directly calls `web_fetch` in the same group of parallel calls as a client tool (one your code runs), the Claude API holds the fetch and returns with `stop_reason: "tool_use"`. The fetch runs after you send back the client `tool_result` blocks.

In the continuation's `content`, the `web_fetch_tool_result` block comes first. Claude's newly generated text follows, and the response has a fresh `stop_reason`, for example `end_turn`. This ordering applies to direct calls. With programmatic tool calling, where code in the `code_execution` tool calls your tool, your results resume paused code, and that block's result arrives when the code completes.